**Attribute values on `anthropic.chat.completions.create`**

The `anthropic.chat.completions.create` OpenTelemetry span reports Messages API values, because the Claude API's OpenAI-compatible endpoint translates every request into a Messages API request. Apart from the span's own attributes (`gen_ai.response.finish_reasons`, `anthropic.request.id`, `gen_ai.response.time_to_first_chunk` and `gen_ai.output.messages`), any attribute taken from a request or response field holds the translated value. That value can differ from what the application sent or received. For instance, `anthropic.thinking.type` reads `adaptive` when the endpoint converts `enabled` to adaptive thinking.